**`blocked_domains` cannot hold `com`**

`blocked_domains` and `allowed_domains` on the `web_search` and `web_fetch` tools in Claude Managed Agents (beta header `managed-agents-2026-04-01`) do not accept a bare top-level domain or a bare registry suffix. `com`, `co.uk` and `gov.uk` are all refused, even though the last two contain a dot. Each entry needs a full domain, meaning a registrable name or a subdomain of one. This Python SDK entry qualifies:

```python
{"name": "web_search", "blocked_domains": ["example.co.uk"]}
```